Priya has spent a month comparing how two versions of the Model Context Protocol (MCP) handle the same client, and she has notes on spec wording that confused her team. She rarely writes SDK code and assumes none of this effort counts toward a role in the project.

It does count. SEP-2148, MCP Contributor Ladder, created 2026-01-15, recognizes specification work as a pathway to advancement alongside code. Four activities are listed: drafting or refining spec text, authoring or co-authoring SEPs (the project's numbered proposals), taking part in protocol design, and compatibility analysis. Priya's version comparison fits the last of these, and turning her notes into improved wording fits the first. She can link that work in a nomination issue. SEP-2148 has Final status and is preserved as a historical record of the design as accepted.